Before signing off on a design, the lead developer of a florist's order-taking chatbot asks a simple question: if we let Anthropic write to our bucket, can we take that back later, and will the chatbot notice?

Both answers are yes. With customer-owned storage in Enterprise Frontier Safeguards (EFS, in beta), the bucket sits in the customer's own cloud account, and the customer can remove Anthropic's access. The procedure is called "Stop using your bucket". There is a version for Amazon S3 and one for Google Cloud Storage, and its steps must be followed in order.

The risk involves Sealed Safety Data, the encrypted prompts, responses, and model reasoning that EFS requires in a customer-owned bucket. Once access is removed, requests in the affected workspace may be refused until access is restored, which could leave the chatbot unable to take orders.